Running your own tool loop means that your code executes the slow job, remembers the open calls, waits, and delivers every result once it's available. That is the arrangement when async tools, which let Claude continue while a minutes-long tool runs, are used on the Messages API with a select model like Claude Fable 5.2. If you would hand the loop to Anthropic, the option to look at is async tools in Claude Managed Agents.